`sk-ant-api01-` is the prefix of the secret of an Enterprise Admin API key, the credential created in claude.ai for a Claude Enterprise organization. The secret is displayed after you create the key, and the full value appears only once. Copy it at that moment and put it in your secrets manager, since there is no second chance to view it whole.